Enrichr MCP Server is Tianqi Tang's Model Context Protocol (MCP) server for gene set enrichment analysis using the Enrichr API. Its feature list in the Claude marketplace includes an item called "GO Enrichment Analysis", which the listing describes as a "Specialized tool for GO Biological Process enrichment analysis".